**How do I ask for two OAuth scopes on a workload authorization grant, and will the agent definitely get both?**

Put both in the `scope` field of the `wag` credential as one string, separated by spaces:

```json
"scope": "tickets:read tickets:write"
```

Getting both isn't guaranteed. Workload authorization grants (a Claude Managed Agents beta, available by request) let an agent call an MCP server as itself, and `scope` only lists what to request. The MCP server's authorization server decides which scopes to grant. The field is optional, but omitting it has two possible results: the authorization server applies its default scope, or it refuses the request. The field is immutable, so changing it means replacing the credential.